The Claude Team plan includes Claude Code and starts from $20 per seat per month, billed annually. It offers self-serve seat management and additional usage at standard API rates. The plan covers Code Review, scheduled tasks (beta), contribution metrics (beta), Claude Cowork, Artifacts, Claude Tag, Microsoft 365, enterprise search, SSO, central billing, admin controls, mixed seat types and up to $500 a month in pooled API credits. Usage limits apply, the price excludes applicable tax, and prices and plans are subject to change at Anthropic's discretion.